Qase Test Management is a plugin listed on the Claude marketplace, at claude.com/marketplace/plugins/qase-test-management. Its listing carries an "Add to Claude" button, through which the plugin can be added to Claude. The listing describes the plugin as a "Comprehensive integration with the Qase Test Management Platform." That description is the listing's own wording for what the plugin offers.